**Q: Under Enterprise Frontier Safeguards, where do our inputs and outputs actually end up, and what do we have to manage ourselves?**

They end up in storage that you bring and control. Under the zero data retention guarantee of Anthropic's Enterprise Frontier Safeguards (EFS), you store your own inputs and outputs, and neither Anthropic nor your cloud provider keeps a copy once the data is delivered. On their side, inputs and outputs are deleted promptly after being written to your storage.

Three controls are left to you. You configure your own access policies, you configure your own audit logging, and you encrypt safety data with your own keys.